# Design note: one Windows policy for Claude Code on WSL

Claude Code running on the Windows Subsystem for Linux (WSL) has two possible homes for managed settings, the policy that an organization deploys. The Boolean key `wslInheritsWindowsSettings` chooses between them. Its default is `false`, under which WSL reads only `/etc/claude-code`. The key has no effect on native Windows.

```json
{
  "wslInheritsWindowsSettings": true
}
```

**Who can turn it on.** Claude Code honors the key only in the machine-wide HKLM registry key, or in a managed settings file or drop-in under `C:\Program Files\ClaudeCode\`. Writing to either location requires Windows admin.

**What changes.** With `true`, Claude Code on WSL reads the Windows policy chain. HKLM and the Windows managed settings file take priority over `/etc/claude-code` and over HKCU, the per-user registry. The Linux-side files become a fallback: `/etc/claude-code/managed-settings.json` and the files in `/etc/claude-code/managed-settings.d/` are read only when no Windows admin document is present.

**HKCU opts in separately.** Turning the chain on from an admin source doesn't bring HKCU policy along. HKCU joins the chain on WSL only when it also sets `wslInheritsWindowsSettings` to `true`.

**The switch is not a policy.** A Windows source whose only content is this key, with the value `true` or `false`, doesn't count as a policy source. If the file shown above is all that the administrator deploys on Windows, a lower-priority source still supplies the policy. To make Windows supply it, the administrator puts actual policy keys in the Windows source as well.